A reviewer at a podcast-editing startup wants to see what a file in the company's S3 bucket said before it was overwritten. She can open the current copy, but she can't list or fetch the older ones.

Her IAM policy covers only current objects. In a customer-owned bucket for Enterprise Frontier Safeguards (EFS, in beta), which receives a Claude workspace's Transcripts and Safety Cases, basic reading relies on `s3:GetObject`, `s3:ListBucket`, and `kms:Decrypt`. Earlier versions call for two additional actions: `s3:GetObjectVersion` and `s3:ListBucketVersions`.

The administrator adds them to the reviewer's own IAM policy with the limits that already apply to her read access. That confines them to `transcripts/` and the review prefixes, which are `review-cases/`, `review-responses/`, `review-summaries/`, and `review-notices/`, with listing restricted by an `s3:prefix` condition. The resources made by the setup file need no edits.